Two sister companies plan to put Claude in front of private tools for real users. The cinema chain runs its showtime server on one Linux host. The streaming arm runs everything on Kubernetes and is tired of handling credentials by hand. Both have so far used the MCP tunnels quickstart, whose Docker Compose setup with manual credential provisioning is meant as the shortest path for local testing.

MCP tunnels, which connect Claude to private MCP servers and are in research preview on Claude Platform, offer two production routes:

- **Deploy with Docker Compose** is a hardened single-host deployment, and it works with or without programmatic access. This matches the cinema chain's lone machine.
- **Deploy with Helm** is a Kubernetes deployment with automatic credential management, which suits the streaming team's cluster and its complaint about manual work.